After obtaining an access token, a developer at an e-learning company reruns a script that invites tutors to the company's Claude Console organization. It still fails with a 403, although the token seems to be configured correctly.

The response's `error.details.error_code` field explains it. The value `api_key_sensitive_actions_disabled` means the Admin API received an API key for a sensitive action, a request such as an invite that changes who has access. API keys can't perform these by default.

A leftover environment variable can cause this. When an access token and `ANTHROPIC_API_KEY` are both set, the SDK and the `ant` CLI send the key. The fix is to clear the variable in the shell and keep the token:

```bash
unset ANTHROPIC_API_KEY
```

The invite should then be sent with the access token, which needs the `org:admin` scope.